Handing a refused turn to a second model is supported when a Claude API request has enabled the beta with the header `resumption-2026-10-08`. The response stops with `stop_reason` set to `refusal`, and any tool calls in it should be left unexecuted. The application then reads `stop_details`, which every response carries while the beta is enabled. Its `resumption` object may report a type that appears at refusals, `available_on_other_model`. The beta is Resumable Messages, and its refusal and fallback rules describe how the other model takes over the turn.